`utilities.stream_until_end_turn` is the helper that holds the streaming event loop for the Claude Managed Agents cookbooks in anthropics/claude-cookbooks. The loop is first walked through line by line in `CMA_iterate_fix_failing_tests.ipynb` and then factored into this helper, so other notebooks import it and avoid repeating the block that begins with:

```python
match ev.type:
```

The helper does not cover `requires_action` idle bounces, which custom-tool agents must handle in addition to `end_turn`. For that reason `CMA_gate_human_in_the_loop.ipynb` and `CMA_with_mongodb_atlas.ipynb` keep their loop inline.